Several engineers have told Grace that repositories they need are not showing up in Claude. She is an owner of the company's GitHub organization, which runs on GitHub Enterprise Cloud with Enterprise Managed Users (EMU), and she wants to rule out a problem on the organization's side.

Claude's GitHub integration relies on the Claude app in GitHub, and an organization owner can inspect it. In the GitHub organization, Grace goes to Settings > Third-party Access > GitHub Apps and checks the Claude app. She confirms two things there: that the app has access to the repositories her engineers need, and that it has no pending permission requests. The engineers have their own part under EMU, which is to connect GitHub while signed in with their managed account and with an active single sign-on (SSO) session.